To save work, a subtitle-generation service keeps a cached copy of each studio's Claude Platform record and refreshes it only when the last-modified timestamp moves. One studio's cached copy says all is well, while a fresh lookup shows that Anthropic has limited it.

The record is a user profile, and the timestamp is `updated_at`. Changes to `enforcement_status` (the one-value summary of open restrictions and bans) and `enforcement_actions` (the list of them) don't reliably update `updated_at`, so it can't serve as the change signal.

The working approach compares the two fields themselves. The service lists user profiles at regular intervals with `enforcement_status[]=restricted` and `enforcement_status[]=banned`, requests pages until `next_page` is `null`, and checks both fields against what it saw last time. A profile that drops out of the list either shows no open action or was deleted. Anthropic sends no webhook events for these changes.